**Claude apps gateway identity provider requirement**

Claude apps gateway lets Claude Code developers sign in through a corporate identity provider (IdP), and that provider must speak OpenID Connect (OIDC). Okta, Microsoft Entra ID, Google Workspace, Keycloak and Dex all qualify, as does any other OIDC-compliant IdP such as PingFederate. Two protocols are excluded: the gateway supports neither SAML nor LDAP for sign-in.